Fatima maintains a large legacy billing system. She has written a Claude Code skill, a set of packaged instructions in a `SKILL.md` file, that surveys the code, and she would like that survey to run in isolation under an agent of her choosing.

Two frontmatter fields handle this, as listed in the skills reference of the claude-code-setup plugin. Frontmatter is the YAML block at the top of `SKILL.md`. Setting `context: fork` runs the skill in an isolated subagent. The `agent` field chooses which agent type is used when the skill is forked, and `Explore` is the example given.

```yaml
---
name: skill-name
description: What this skill does and when to use it
context: fork
agent: Explore
---
```

Fatima adds both lines. The first provides the isolation she wants, and the second selects the agent type for the forked run.